**Which spend limit actually applies to a member?**

*Between personal caps and group caps, I've lost track. How does Claude Enterprise work out someone's real limit, and is there a fallback if nothing is set?*

The effective spend limit is evaluated in this order:

1. **Individual limit.** If the member has one, it applies regardless of group membership.
2. **Group limit.** Without an individual limit, the member's groups are checked. When several of them have spend limits, the Multi-group spend limit setting determines whether the higher or the lower one applies.
3. **No limit.** A member with no individual limit who belongs to no group with a spend limit has no spend limit applied.

The third case answers your fallback question: someone outside every limited group, with no cap of their own, is uncapped.